**Decision guide: how should an MCP server get access to a third-party API?**

A Model Context Protocol (MCP) server often has to call an external service on a user's behalf. SEP-1036 (created 2025-07-22, status Final) weighed the options below. It is a historical record, so confirm the details in the current specification.

**Forward the MCP client's token to the external service?** No. This is token passthrough, and the proposal rejected it because of the security concerns documented in MCP's Security Best Practices.

**Let the client obtain extra tokens and give them to the server?** No. That option was rejected for the same reason.

**Send the user to the service with URL mode elicitation?** Yes. Elicitation is the way a server requests information from a user, and URL mode moves the interaction to the browser:

```json
{
  "jsonrpc": "2.0",
  "id": 3,
  "method": "elicitation/create",
  "params": {
    "mode": "url",
    "elicitationId": "550e8400-e29b-41d4-a716-446655440000",
    "url": "https://github.com/login/oauth/authorize?client_id=abc123&state=xyz789&scope=repo",
    "message": "Please authorize access to your GitHub repositories to continue."
  }
}
```

The `mode` field is mandatory. As a breaking change, the proposal requires every `elicitation/create` request to set it to `"form"` or `"url"`. Form mode is for non-sensitive information gathered through the client.

Choosing URL mode fixes what each party does. The third-party service interacts directly with the user through a secure browser context. Sensitive data that the MCP server obtains this way is never visible to the MCP client. The server must independently verify who the user is.